The guide "Using MCP Tools in Commands and Agents" (tool-usage.md, in the mcp-integration skill of the plugin-dev toolkit, anthropics/claude-plugins-official) ends by stating what effective use of Model Context Protocol (MCP) tools in Claude Code plugins requires. It names six practices: understanding tool schemas via the `/mcp` command, pre-allowing tools in commands appropriately, handling errors gracefully, optimizing performance with batching and caching, providing good UX (user experience) with feedback and clear errors, and testing thoroughly before deployment. Pre-allowing means listing tools in a command's frontmatter:

```markdown
---
description: Create a new Asana task
allowed-tools: [
  "mcp__plugin_asana_asana__asana_create_task"
]
---
```